**Taking over context setup for a single session**

Some self-hosted Claude Managed Agents (beta) deployments claim work on their own and need only the tool calls executed. In that arrangement your code creates the `AgentToolContext`, assembles a tool list from it, and hands the list over as `tools` (Go: `Tools`). The cap on simultaneous tool calls known from `EnvironmentWorker`, `max_concurrent_calls` (TypeScript: `maxConcurrentCalls`; Go: `MaxConcurrentCalls`), is accepted as well. The helper that works this way is the session tool runner:

- Python: `client.beta.sessions.events.tool_runner()`
- TypeScript: `client.beta.sessions.events.toolRunner()`
- Go: `client.Beta.Sessions.Events.NewToolRunner()`